Hiro is setting up Claude Code for a data pipeline rewrite. A colleague's old notes suggest running one model for everyday turns and attaching a stronger one to weigh in on hard decisions. He wonders whether to copy that arrangement.

The notes describe Claude Code's advisor tool, in which Claude consults a second, typically stronger model at key moments. The advisor is deprecated and turns off in January 2027. Claude Code has been optimized to run without it, so Anthropic recommends choosing a single strong model instead.

Hiro can skip the two-model pairing and pick his main model with this command in the session:

```
/model
```

Choosing one strong model there follows the current recommendation, and his pipeline work won't depend on a feature that is scheduled to turn off.